**Our Claude Desktop on third-party (3P) devices get their settings from the Enterprise Admin Console. Where do I switch telemetry off?**

Use the console's **Telemetry & updates** page. For an app configured through the Enterprise Admin Console, that page is where an administrator turns the telemetry categories on and off. Essential telemetry is crash, error, and performance reporting, and non-essential telemetry is product analytics such as feature adoption, session counts, and UI interactions. Neither carries prompt or response content.

If the same device also has a managed profile containing telemetry keys, check whether those keys apply on a device that uses the console before relying on them. Some connections to Anthropic remain for console-configured apps whatever you turn off, such as the configuration download from `api.anthropic.com`.